The `claude_pubsec_identity_configured` activity records that the SAML IdP (identity provider) configuration was updated for a public sector organization. The Claude Compliance API returns it from `GET /v1/compliance/activities` as a `ClaudePubsecIdentityConfigured` object. It carries two boolean fields, `idp_saml_config_updated` and `magic_link_toggled`. A third boolean, `magic_link_enabled`, differs from those two in being optional and nullable.